An event about the Smart Reports attribution setting does not prove that the setting changed. That setting controls whether reports may be opened with findings tied to individual, identified members, and the Compliance API logs each write to it, including one that repeats the existing value. Telling a real change from a repeat means comparing the before and after states on the `claude_insights_attribution_setting_updated` activity. These are `previous_value` and `current_value`, both booleans that may be missing or null, and equal values indicate a rewrite of the same value.